**Scoping what an automated reader can fetch**

A pet-adoption site is building a background job to download messages that Anthropic flags. The developer set up Workload Identity Federation with the `flagged_messages:read` scope and wants to know what the job's access token won't reach.

On Claude Platform, the Safety Cases API (beta, part of the Compliance API) puts two limits on an access token:

* It reads a message only if one of the organization's Safety Cases, Anthropic's notices of flagged messages, lists it.
* It can't read a message sent with a user profile. That request returns a 404 error.

The job should therefore take its IDs from each case's `transcripts`. For a user-profile message, Anthropic writes the Transcript file to the workspace's Case bucket, if the workspace has one, so the job can look there. Some Enterprise Admin API keys can also read such messages in some organizations.